Marking a folder read-only in Claude Desktop on 3P does not always reach every part of the app. If the folder contains Claude's own data, the home folder being one example, only tasks enforce the restriction. If a Code session runs on a device or SSH host where Claude Code managed settings exist, just the file tools are limited, except when those managed settings give `parentSettingsBehavior` the value `merge`. Both exceptions apply to entries in `allowedWorkspaceFolders` whose `mode` is `ro`.